# Code review: "Update MCP client messages for SEP-1319"

**The pull request.** A developer on a team with a compliant Model Context Protocol (MCP) client, written in TypeScript, read SEP-1319 ("Decouple Request Payload from RPC Methods Definition", created 2025-08-08, status Final). That proposal defines request payloads as standalone named schemas. The developer saw the new name `CallToolRequestParams`, concluded that outgoing `tools/call` messages needed a different shape, and labelled the work a breaking change. The client currently builds this method and payload:

```ts
const call = {
  method: "tools/call",
  params: { name: "lookup", arguments: { query: "example" } },
};
```

**Reviewer's comments.**

1. Please leave this object as it is. SEP-1319 does not touch the JSON format of MCP messages as they travel between client and server. Compare the definitions that the proposal gives:

```ts
export interface CallToolRequestParams extends RequestParams {
  name: string;
  arguments?: { [key: string]: unknown };
}

export interface CallToolRequest extends Request {
  method: "tools/call";
  params: CallToolRequestParams;
}
```

The `params` field still holds `name` and an optional `arguments`, which is what our code sends. Only the place where those fields are declared has moved.

2. We keep our compliance. A client that satisfied the specification when payloads were defined inline satisfies the decoupled version too, because the JSON produced under each is identical. The same is true of the compliant servers that we call.

3. Remove the "breaking" label. For existing implementations like ours, SEP-1319 is non-breaking.

4. If the goal is to confirm that we meet today's requirements, SEP-1319 is the wrong reference. It preserves the design as accepted and omits whatever changed in the protocol afterwards, so compare our client against the current MCP specification and its changelog.

**Outcome.** The pull request was closed with no change to the message-building code.